How many failure cases should the test plan for a knitting-pattern assistant cover? Its tester has written one, "streaming breaks", for replies that the Claude API sends piece by piece.

A streaming request has three distinct ways to fail:

1. **Before the stream starts.** The ordinary errors apply, caught by error code, HTTP status or connection failure. In Python, examples are `anthropic.EnforcedSpendLimitReachedError`, `anthropic.RateLimitError` and `anthropic.APIConnectionError`.
2. **An error event after the start.** The API has already returned 200, and the SDK doesn't retry. Python raises `anthropic.APIStatusError`, and the code checks `error.type` or the error code.
3. **A connection lost in mid-stream.** No error event arrives, and the connection-error branch might not catch it. The SDK error types reference tells what does.

For continuing a response after a stream fails, the error recovery guidance for streams applies. The handlers need the latest SDK version.